The Claude advisor tool (beta) makes a stronger model available to the executor, the model running the task, but adding it does not guarantee a call. Anthropic offered a Claude Opus 5.5 advisor to Claude Haiku 5.5 at `medium` and Claude Sonnet 5.5 at `high` on 198 GPQA Diamond questions, two runs each, with no system prompt asking for consultations. Neither consulted it on any question, yet cost per question rose 12% for Haiku 5.5 and 25% for Sonnet 5.5. An advisor helps only when consulted.